**`disableDirectMcpSkills` set to `false` for Team and Enterprise**

`disableDirectMcpSkills` is a Claude Code managed setting that governs skills from Model Context Protocol (MCP) servers other than connectors, including plugin servers. Setting it to `false` turns those skills on for Team or Enterprise members who sign in with `/login`. Put it in the highest-ranked admin source the organization uses. For cloud sessions, set it in server-managed settings, after checking how those affect device settings. Do so only if members' servers are trusted, since skill instructions or code can make Claude take unintended actions, including through prompt injection.